The head of a tutoring company, an Owner on a Claude Team plan, finds that staff have more starting options than they need. She wants tutors to begin only from documents and presentations, yet she worries about a spreadsheet that a colleague built in Claude last month.

Artifact templates handle this. Templates are the starting points users pick when they create an artifact in Claude, and on Team and Enterprise plans admins choose which ones are available. She goes to Organization settings > Artifacts and, under Templates, turns on the ones she wants to offer, here Docs and Slides. She turns off the others, including Sheets (beta).

Her colleague's spreadsheet is safe, because turning a template off doesn't affect artifacts that users already made with that template.